**Q: Claude already listed references under its answer, so I'm covered, right? And what do I do when it gives none?**

References alone don't settle it, since an AI model can cite a paper that doesn't exist. That is one form of hallucination, an error in which the AI makes something up.

Two requests help reduce hallucinations with Claude or another AI. When an answer comes without support, ask the AI to find sources that back up its claims. When it has already given sources, ask it to check that those sources actually support what it is saying. For example: "Check that each source you cited supports the claim attached to it."